**Inputs that `quote-build` takes from other skills**

`quote-build` in Claude for Manufacturing depends on sibling skills in the same plugin for several inputs:

- the intake form, from `customer-inquiry-intake`
- the consolidated dataset, including `routings` and `operation_actuals`, from `data-consolidate`
- a geometry estimate per line, from step 7 of `rfq-to-quote` or typed by the estimator
- the awarded supplier bid for an outside process, from `supplier-quote-request`, when this quote started the sourcing event